**The browser use tool in the Claude API**

The browser use tool lets Claude operate a web browser, but Anthropic does not run that browser. It is a client-side tool: the developer's application hosts the browser, Claude asks for actions, and the application carries them out and reports what happened.

A request declares the whole capability with one entry in `tools`:

```json
{"type": "browser_toolset_20260801"}
```

The entry has no `name` field, which sets it apart from a user-defined tool, and the request needs no beta header. That single entry stands for a toolset, a group of member tools that includes `navigate`, `read_page`, `left_click`, `type` and `screenshot`. Claude often calls several members in the same turn. Every call arrives as its own `tool_use` block. The block's `name` is the member being called, the block carries `"toolset_name": "browser"`, and `input` holds the parameters of that member and nothing else.

Model support covers Claude Opus 4.8 and later, Sonnet 5 and later, Haiku 5.5, and the Fable and Mythos models. Managed Agents does not offer the browser use tool.

Developers working in Python or TypeScript should begin with the SDK's browser toolset class, which is in beta. The tool runner, the SDK's beta helper for executing tools, can drive that class. Its documentation is at `https://platform.claude.com/docs/en/agents-and-tools/tool-use/browser-use-sdk.md`. Handling each `tool_use` block by hand is the other route.